Every row in Aisha's file browser has a save-to-disk button. She builds the front end for an architecture studio's tool on Claude Platform, and she wants the button to appear only where the file can really be fetched, without testing each one by trial and error.

The answer is already in the data she loads. Metadata objects returned by List Files (`GET /v1/files`), part of the Claude API's beta Files API, include `downloadable`, a boolean that says whether the file can be downloaded. The field is optional and defaults to `false`, so her code should show the button only when the value is `true` and treat a missing field as not downloadable.

```json
{
  "id": "file_011CNha8iCJcU1wXNR6q4V8w",
  "filename": "document.pdf",
  "downloadable": false
}
```

For this excerpt of a record, the button stays hidden.